`sources.reply_mode.slack_grid_channel` belongs to the `anthropic_beta_claude_tag_slack_channel` resource, which represents a Slack channel set up for Claude Tag in the Anthropic Terraform provider (public beta). It has a read-only `slack` attribute, documented as "Slack's own identifiers for the channel under that other workspace." Inside are two read-only strings. `channel_id` is Slack's identifier for the channel and starts with `C` or `G`, such as `C0456EFGH`. `workspace_id` identifies the workspace the channel is in and starts with `T`, such as `T0123ABCD`.